A hospitality group's administrator is adding a remote booking server to Claude and wants each employee to sign in to it.

In Claude Desktop on 3P (third-party), an `http` or `sse` entry in `managedMcpServers` takes an `oauth` object that sets OAuth sign-in for the remote MCP server. There are three ways to identify the app: register a client automatically, use the organization's own client ID, or use an Anthropic-hosted client identity.

The configuration window calls the first **Auto-register (dynamic client registration)**, and it is written `"oauth": true`. The second is **Bring your own client**, meant for providers that require an OAuth client you register, with its ID placed in `clientId`. The administrator checks whether the booking provider requires a registered client, and brings the group's own if it does.